A bedtime-story app shows each tale line by line while Claude writes it into a tool. The team plans to move from `claude-sonnet-4-6` to `claude-opus-5-6` and fears the live effect depends on the old model.

The effect comes from fine-grained tool streaming, which passes tool input to the client without server-side buffering or JSON validation. Every Claude model offers it, so the model choice can rest on other grounds. With the Python SDK, the tool flag stays and the model name changes:

```python
client = anthropic.Anthropic()

with client.messages.stream(
    model="claude-opus-5-6",
    max_tokens=1024,
    tools=[
        {
            "name": "save_story",
            "description": "Save a bedtime story",
            "eager_input_streaming": True,
            "input_schema": {
                "type": "object",
                "properties": {"text": {"type": "string"}},
                "required": ["text"],
            },
        }
    ],
    messages=[{"role": "user", "content": "Save a story about a sleepy fox."}],
) as stream:
    for event in stream:
        if event.type == "content_block_delta" and event.delta.type == "input_json_delta":
            print(event.delta.partial_json, end="")
```

The joined fragments may be invalid JSON, and a `max_tokens` stop can end the story midway, so any later parse must be guarded.